A toolbar mock-up for an interior-design chat app includes a switch that flips the serving geography in the middle of a conversation. Each conversation is a session in Claude Managed Agents, meaning one stateful interaction with a saved agent.

The switch can't work there. `inference_geo`, the pin on the geography that serves model requests, is fixed for a session's lifetime and can't change mid-session. There are two places to decide it: on the agent's `model` object, or in a `model` override at session create, which sets or clears the pin for that one session.

So the choice moves to the "new conversation" screen, and the app sends it in the override:

```json
{"id": "claude-opus-5-6", "inference_geo": "global"}
```

Omitting `inference_geo` from the override clears the agent's pin for that session. A user who wants a different geography partway through needs a new session.